**More refused clicks on macOS, more reviewed commands in auto mode**

*Q: Since updating Claude Code on my Mac, computer use refuses clicks it used to make, and in some apps it only looks. Did I break a setting?*

An update is the likelier cause. Claude Code 2.1.336 (December 3, 2026) updated computer use on macOS to newer safety rules. Under those rules more clicks are refused, and some apps are view only, which matches both things you describe.

A second change in that release affects people who use auto mode: it was changed to review more Bash and PowerShell commands. The two changes have different scopes. The newer safety rules were for computer use on macOS, while the wider review was for shell commands in auto mode.